# Adapting the `federated-ci` example to a support team's repository

A support team keeps its agents in `example-org/triage-agents` and wants pushes to `main` to deploy on the Claude API with no stored credential. The `organization/federated-ci` example in `anthropics/terraform-provider-anthropic` has the needed parts: a workspace, a service account with the developer role in it, a federation issuer, and a federation rule. With those, GitHub Actions workflows act as the service account.

**Find the IDs.**

```sh
gh api repos/example-org/triage-agents --jq '.id, .owner.id'
```

The first value is the repository's ID and the second is its owner's. Store them as strings in `github_repository_id` and `github_repository_owner_id`.

**Add the account to the workspace.** The configuration already declares `anthropic_workspace.support` and `anthropic_service_account.ci`, and this resource connects them:

```hcl
resource "anthropic_workspace_service_account" "ci" {
  workspace_id       = anthropic_workspace.support.id
  service_account_id = anthropic_service_account.ci.id
  workspace_role     = "workspace_developer"
}
```

**Say which runs qualify.** Inside the `anthropic_federation_rule`, match on claims. The token's subject is a poor choice because GitHub Actions writes it in more than one format.

```hcl
match = {
  claims = {
    repository_id       = var.github_repository_id
    repository_owner_id = var.github_repository_owner_id
    ref                 = "refs/heads/main"
    event_name          = "push"
  }
}
oauth_scope = "workspace:developer"
```

**Apply as an admin.** The resources use the default provider block, so an organization admin first runs `ant auth login --profile admin --scope org:admin` and then applies.

**Know the limit.** The resulting workflow manages resources inside the support workspace. Its `workspace:developer` scope does not extend to organization resources, so it cannot manage the workspace, service account, issuer, or rule.